A note-taking app offers a model picker with Claude Haiku 4.5, Claude Sonnet 4.6 and a Fable model. Its developer has begun a lookup table that records how much earlier reasoning each one retains, so that the app can compensate in code.

The differences are real. Without further instruction, Claude Haiku 4.5 keeps thinking only for the turn in progress, whereas Claude Sonnet 4.6 and all Fable models keep all prior thinking.

The table becomes unnecessary with `clear_thinking_20251015`, the thinking block clearing strategy of context editing, because it overrides the per-model default. Code that runs across multiple model classes should include this strategy and set `keep` explicitly instead of relying on each model's default.

The developer adds the strategy to `edits` in `context_management` on every request and chooses a `keep` value deliberately. Context editing is in beta on the Claude API, so requests need the header `context-management-2025-06-27`.